A florist delivery network exposes its order tools through an MCP server whose address contains an encoded space, written `%20`. The team runs self-hosted Claude Managed Agents and wants its server to obtain an OAuth token for each agent that calls those tools.

The feature for this is workload authorization grants (WAG, in beta), and the address has to change first. Grants need an MCP server that uses the streamable HTTP transport, at an `https` URL with no query and no `%`. An address shaped like `https://mcp.example.com/tickets` qualifies.

Two more checks belong on the team's list before setup: every server must run the latest release, and the API client must point at the team's own server. A partner company that doesn't yet have self-hosted Claude Managed Agents would request access by contacting its Anthropic account team.